**Q: After running Claude's Excel skill, how do I check that the file really got downloaded?**

Inspect the download results before you report success. The Claude Cookbook's financial Skills notebook (Python) prints a summary, then tests that the results are non-empty and that the first entry's `success` value is true:

```python
print_download_summary(results)
if len(results) > 0 and results[0]["success"]:
    print("File created successfully!")
```

`results` is the second value returned by the notebook's own `create_skills_message` helper, which downloads the generated files. `print_download_summary` comes from the notebook's `file_utils` module. Testing the length first avoids indexing an empty result. The notebook runs this check after its `xlsx` dashboard, its `pptx` executive presentation and its `xlsx` portfolio workbook.